**A slow reply shortens the time left to hit the cache**

Imagine Claude spends four minutes answering a Messages API request in a cached conversation, and the user takes two more minutes to respond. The next request arrives too late to read the earlier turns from the cache, and `cache_read_input_tokens` drops. The user actually had only one minute, because the countdown ran from the start of the last request that used the cache. This is the five-minute expiry of the prompt cache, which applies unless `cache_control` sets the one-hour `"ttl": "1h"`.